# A conversation about a preview server that disappeared

Two engineers discuss a Claude Managed Agents session (beta, header `managed-agents-2026-04-01`) that uses async tools in a cloud environment. One of the agent's scripts started a server with this `bash` call:

```bash
python -m http.server 8000 &
```

**Junior:** The server was up, and later it was gone. The script was open the whole time.

**Senior:** An open script doesn't protect it. A background process can stop when the sandbox gets no calls for a few minutes.

**Junior:** Why would the calls dry up?

**Senior:** There are several possible reasons. The server can pause scripts while the agent has a lot of unread output. It can delay a call while other calls run or wait on you, or while the agent responds, lists the thread's scripts, or ends one. At a rate limit on your organization's sessions, it retries the call later, and the thread does nothing else in the meantime.

**Junior:** Does the background process at least keep the thread `running`?

**Senior:** It doesn't. It can also outlive the call's timeout or an interrupt, so those aren't reliable ways to get rid of it.

**Junior:** What if the agent ends the script?

**Senior:** Then the server ends the script's running command too, along with the background processes that this command started. The same applies when the server ends a script at the memory limit, which caps the memory that a thread's open scripts use together.

**Junior:** Is that a clean shutdown?

**Senior:** No, the command can't clean up. Expect that locks or partly written files may be left behind.

**Junior:** Then I'll have the script check that the server is up before using it, and look for leftovers before starting it again.